# Code review: a streaming workaround for Claude Code behind a Bedrock gateway

**Reported problem.** Through the team's gateway to Amazon Bedrock, every Claude Code reply appears all at once after a wait. The gateway strips `Content-Type` and re-emits the stream as server-sent events.

**Proposed change to the shell setup:**

```bash
export CLAUDE_CODE_USE_BEDROCK=1
export CLAUDE_CODE_DISABLE_BEDROCK_CONTENT_TYPE_DEFAULT=1
```

**Comment 1: the diagnosis is right.** A missing or blank header is harmless when the body passes through unmodified, because Claude Code assumes Amazon Bedrock's event stream and decodes it. This gateway also changes the body, so decoding fails and each turn falls back to the slower non-streaming path. The second variable tells Claude Code to read the body as server-sent events, which fits this case.

**Comment 2: the gateway can be fixed directly.** Bedrock sends `InvokeModelWithResponseStream` output as a binary event stream with `Content-Type: application/vnd.amazon.eventstream`, and an intermediary must relay the body and headers as sent. Forwarding both unmodified ends the fallback, and it also resolves the content-type error that a rewritten header causes.

**Comment 3: ask which API the gateway accepts.** Once it converts the stream to server-sent events, it is no longer serving the Amazon Bedrock API. If it also takes Anthropic Messages API requests, treat it as an LLM gateway and use `ANTHROPIC_BASE_URL` instead of the Bedrock variable:

```bash
unset CLAUDE_CODE_USE_BEDROCK
export ANTHROPIC_BASE_URL=https://your-gateway.example.com
```

That option applies only when the gateway accepts Messages API requests, so confirm it with the gateway's owner first.